A research manager at a consultancy has many teams working inside separate Claude projects. On a given morning he wants to learn which projects saw activity the previous day, one row per project.

Two analytics endpoints in the Claude API's beta Organization API return per-project activity for a given day. Get Chat Project Usage lives under the chat app path, and Get Project Usage has a shorter path:

```
GET /v1/organizations/analytics/apps/chat/projects
GET /v1/organizations/analytics/projects
```

Anthropic's reference describes both in the same words: per-project activity for a given day, with cursor-based pagination. That means a long list of projects comes back in pages, and the caller follows a cursor to fetch the next one. Either call covers a single day, which fits the manager's question about yesterday.